**Workspace page vs. Slack page in Claude Tag: what's the difference?**

They differ in how far the access spreads. Access added on a workspace's page, or a bundle of access applied to that workspace, reaches every channel of that one workspace. Access added on the **Slack** page, or a bundle applied there, reaches every channel of every paired workspace. Use the workspace page for a tool that one workspace should have throughout, and the **Slack** page for a tool that Claude should have in all paired workspaces. One exception applies to both: credentials inherited from the workspace or the **Slack** page don't reach a channel shared with another company through Slack Connect.